Claude for iOS lets you permanently delete your Claude account in four steps. Open the Claude app and tap "Settings." Find the Account section and tap "Profile." Tap "Delete account," then tap "Delete" to confirm. The account can't be recovered afterward, so export any data you want on web or desktop first. Pro and Max subscribers cancel and wait for the subscription to lapse before deleting, and account settings note when support must be contacted instead.